**Walkthrough: returning to a Claude Code project after time away**

Marco left several threads running in a Claude Code project, the feature (in public beta on Pro, Max, Ultra, Team, and Enterprise plans) where Claude starts one thread per task from a single conversation. He had closed the Overview pane, the panel beside the conversation that tracks threads and that starts out open in a new project.

The side panel button at the top right shows a dot, so a thread is waiting on him. Clicking the button reopens the pane.

He clicks that thread's row in the **Threads** tab, and the thread opens in the pane. Clicking it in the conversation would do the same. He reads Claude's messages and answers the permission prompt the thread was waiting on. A second thread is heading the wrong way, so he opens it, presses **Stop**, which stands in for the send button while a thread is working, and types a correction in its message box.

An older thread appears under **Resolved**, though neither he nor Claude marked it done. It resolved automatically after a week with no activity, and he reopens it from the thread's menu. He could have marked it done from that menu himself, and Claude marks a thread done once he takes the last step, such as merging its pull request.

To find a report a thread wrote, he opens the **Context** tab, which holds thread output alongside the files and folders he added. **Scheduled tasks**, under the **+** after the tabs, lists the cloud scheduled tasks Claude set up from this project.

Finally, in the desktop app, he chooses **Notifications** in the project's sidebar menu to add an alert whenever a thread finishes a turn. The same item turns the project's notifications off.